A treasury analyst's company has been in TRES Finance for a long while. This morning he only needs to add two new wallets, and later he wants to check balances and pull fresh on-chain data. He has no wish to walk through a full account setup.

The TRES Finance plugin for Claude Code routes single tasks like these to dedicated skills rather than to `tres-onboarding`, the skill that runs the complete 8-step flow for a new entity. The description of `tres-onboarding` spells out the mapping. A request to "add wallets" without mention of onboarding goes to `tres-wallets-upload`. "Validate balances" alone goes to `tres-asset-balance-validation`. "Run a commit" alone, which means collecting on-chain data, goes to `tres-data-collection-commit`. By phrasing each request as just the task, the analyst gets the matching skill and skips the full pipeline.